**Q: To keep the history tidy, my harness prunes old system messages, including tool definitions that have since been superseded. They're only configuration, so the thinking check ignores them, right?**

It does not ignore them. A `role: "system"` message that defined a tool under the Claude API beta `inline-tools-2026-09-15` is part of the conversation once it has been sent. Preserved thinking verifies a replayed `thinking` block against the conversation that preceded it, and deleting or rewording a definition message is an edit like any other.

Exempt those messages from pruning and resend them as they were first sent. When a tool needs different wording, append another `tool_addition` block with the new definition under the same name, which replaces the tool from that message on. When it should go away, append a `tool_removal` block.